Fable 5.2 has its own rule for fast mode, Claude Code's faster configuration with a higher cost per token. Switching to Fable 5.2 turns fast mode off unless you turned it on while using Fable 5.2. To enable it, run `/fast` on Fable 5.2. On the Anthropic API, that choice lasts across sessions until you turn fast mode off or turn it on with another model, unless per-session opt-in, which resets fast mode each session, is set.